A complete discounted cash flow (DCF) valuation engine and a sensitivity testing framework are the two pieces of code that ship with the Financial Modeling Suite for Claude. The valuation engine is the script `dcf_model.py`, and the testing framework is the script `sensitivity_analysis.py`. Both are listed under "Scripts Included" in the `SKILL.md` of `creating-financial-models`, a custom skill in Anthropic's claude-cookbooks repository.